A marketing coordinator with raw footage and no editing background asks whether a coding agent has ever been used to cut a real product video. One case comes from Anthropic itself. According to Thariq Shihipar, a member of technical staff there, the launch video for Claude Fable was edited end-to-end using Claude Code. He describes the project in "A field guide to Claude Fable 5: Finding your unknowns," dated July 6, 2026, and is frank that it was a new domain for him: "I'm by no means an expert." He began with what he did know and worked outward. He asked Claude to explain how transcription worked, asked for a prototype to test a UI timed to his words, and asked to be taught color grading when the video looked a bit muted.